A second wait, in Claude API latency optimization, is another latency metric the user watches while the main one is being shortened. Time to first visible output is an example when whole-task time is the target. A candidate change can improve the main metric and push the second in the wrong direction. The `/claude-api latency-optimize` workflow assumes that the worst acceptable value for the second wait is no worse than today.